The text editor tool, which lets Claude view, create and edit text files through the Messages API, can be used alongside other Claude tools. Two checks apply when tools are combined. First, the tool version, an identifier such as `text_editor_20250728`, should match the model being used. Second, the token budget should account for the additional token usage of all the tools in the request, the text editor tool included.